**Q: What can I filter skill usage by? I tried a field name of my own and got a 400.**

That status is what `GET /v1/organizations/analytics/skills` returns for an unsupported filter dimension. The Claude API's beta Get Skill Usage endpoint accepts five dimensions in `filter[]`: `product`, `rbac_group_id`, `share_status`, `skill_name` and `user_id`. Anything else returns 400.

The dimension goes before the colon in a `dimension:value` entry. For example, this request limits one day's results to the Cowork product:

```
GET /v1/organizations/analytics/skills?date=2026-03-02&filter[]=product:cowork
```

Calls need an API key with the `read:analytics` scope, and the organization must be on a Claude Enterprise plan.